**Worked example: the repo-settings guard on a Claude Code self-hosted runner**

An operator on an Enterprise plan is taking a Claude Code self-hosted environment to production. The feature, in public beta on Team and Enterprise plans, runs cloud sessions on runners in the organization's network, and those runners execute arbitrary, model-directed code for everyone who can dispatch to the environment. One hardening item is the repo-settings guard, a scan that the runner performs on each repository's committed settings.

A session arrives for a repository whose committed configuration contains these items:

| Item | Guard result |
| :- | :- |
| `additionalDirectories` entry resolving outside the session's workspace | Violation |
| `Write` rule in `permissions.allow` resolving outside the workspace | Violation |
| `env` block with one variable | Violation |
| `sandbox.enabled: false` | Violation |
| A Bash rule | Not covered |
| Hooks | Not covered |
| `.mcp.json` | Not covered |

The first two are grants that reach beyond the session's own workspace. `Edit` and `NotebookEdit` rules, and `sandbox.filesystem.allowWrite` or `allowRead` entries, are treated the same way. The third counts because any non-empty `env` block does. The fourth is an operator-posture override.

What happens next depends on the runner flag `--confine-repo-settings`. In `warn` mode, the default, the runner logs the violation and spawns the session anyway. In `enforce` mode it refuses the session. In `off` mode no scan takes place. The operator selects `enforce` before connecting production systems. Whatever the operator does with `--trust-workspace`, the guard still runs.